Marta, a backend developer at a travel booking firm, has been asked to add Claude to the company's product. So far she has learned from scattered blog posts, and she wants one ordered path from a first request to agents. The course "Building with the Claude API" on Claude Academy (academy.claude.com) fits that goal. Its modules, in order, are Accessing Claude with the API, Prompt evaluation, Prompt engineering techniques, Tool use with Claude, RAG and Agentic Search, Features of Claude, Model Context Protocol, Anthropic apps (Claude Code and computer use), Agents and workflows, and a Final assessment. RAG stands for Retrieval Augmented Generation. Marta can open the course under Courses on Claude Academy, begin with Accessing Claude with the API, and follow the modules through to the Final assessment.